Priya keeps a running timeline of the AI tools her small software consultancy relies on, and a client has asked her when the quicker way of running Claude Fable 5.2 first appeared. The date she needs is November 9, 2026. On that day, Anthropic's changelog on claude.com announced that Fast mode was available for Claude Fable 5.2.

Fast mode is a setting that runs the same model with a faster setup. The announcement gave it up to 2.5 times the output speed, priced at $16 per million input tokens and $80 per million output tokens. For her timeline, Priya writes one line: "Nov 9, 2026: Anthropic makes Fast mode available for Claude Fable 5.2."